**Q: Which egress settings do I need in Helm when upgrading self-hosted Claude Managed Agents from 0.14.0? We never set any and just want the same behavior as before.**

You now have to be explicit. For Kubernetes deployments coming from 0.14.0 or earlier, `helm upgrade` requires `egress.mode`, and it must appear in every sandbox values file (such as `cma-values.yaml`).

The value that matches the old default is `publicInternet`. Set it along with two companion settings:

* `egress.clusterCIDRs`
* `egress.cmaServer`

With those three in place, you keep the earlier default. If you have several sandbox values files, check each one, since the requirement applies to all of them.